Lena maintains a mobile game and is halfway through a refactoring conversation in Claude Code. She wants to carry on from the couch, but connecting her phone fails with `Remote Control got an unexpected server response`. She doesn't want to give up the conversation to fix it.

Remote Control links claude.ai/code or the Claude mobile app to a Claude Code session on her machine. The error means her version of Claude Code couldn't read the server's reply, so she updates and then resumes. First she exits Claude Code. Next, in her shell, she runs:

```bash
claude update
claude --continue
```

The first command updates Claude Code, and the second resumes her conversation. As the last step, she types `/remote-control` at the Claude Code prompt to reconnect.